Calling Claude and running an organization are separate jobs on Claude Platform, and each has its own kind of API key, a secret you create and include in every request. For Messages, Files, Managed Agents, and other APIs that call Claude, the matching secret is a Developer API key. Management and reporting work, done through APIs such as the Admin API or the Compliance API, takes an Admin API key.